**List Service Account Workspace Members omits archived service accounts**

The Claude API's List Service Account Workspace Members endpoint, `GET /v1/organizations/workspaces/{workspace_id}/service_accounts`, leaves memberships of archived service accounts out of its results. This rule concerns the service account being archived. An archived workspace is a separate case, in which the endpoint returns 400 rather than a list.